Logs from a city's recycling helper show residents asking it to write cover letters and solve homework. The developer has been adding banned words to a list by hand, and the list keeps missing things. The helper runs on the Claude API and is supposed to be non-promptable, so the product has to enforce its limits.

The Claude Platform guardrail that fits is screening requests and replies. A lightweight model checks traffic in both directions: what end customers send, and what Claude returns. Anything outside the task is declined.

In the recycling helper, a question about pizza boxes passes the request check and a cover-letter request is declined. A reply that has drifted away from waste sorting is caught by the reply check. Anthropic's "Mitigate jailbreaks and prompt injections" guide shows how to check what end customers send.